Hooks, MCP servers, and credential helpers run by Claude Code don't receive the gateway address from the Enterprise Admin Console connection while a developer is signed in. They also don't receive a base URL that isn't the cloud provider's own service address. These programs get whatever address the computer's managed settings or the developer set, or none at all. Claude Code versions before 2.1.336 do pass them the gateway's address. When one of these programs needs the address, an admin puts it in the managed `env`, for example as `ANTHROPIC_BASE_URL` for a gateway.